To have Claude Opus 5.6 reason through a hard question, show a summary of that reasoning and work at a chosen depth, a Python developer needs one Claude API call. Depth is picked from `low`, `medium`, `high`, `xhigh` and `max` and passed as `output_config.effort`. The adaptive mode and the summarized display go in `thinking`. Both are keyword arguments of `client.messages.create`.

```python
response = client.messages.create(
    model="claude-opus-5-6",
    max_tokens=16000,
    thinking={"type": "adaptive", "display": "summarized"},
    output_config={"effort": "xhigh"},
    messages=[{"role": "user", "content": "How many weekdays fall in March 2031?"}]
)
```